**Renaming or redescribing a listed plugin**

Changing the name or short description of a plugin in the Claude directory takes a new published version, because both are drawn from files in whichever version is currently live. Wording that an Anthropic reviewer put into either field during review is the exception, since the listing holds on to the reviewer's text. Otherwise, the files to edit before publishing are `plugin.json` and the plugin's README.